The launch command of the multi-agent-swarm plugin, reproduced in the command-development skill of Anthropic's plugin-dev plugin, has an interactive mode that applies only when the user has not provided a task list file. In that mode the command instructs Claude to call AskUserQuestion, the tool that presents questions with selectable options, for three setup questions. They come in a fixed sequence: first the agent count, then the task definition approach, and last the coordination mode.